# Case comparison: three organizations verify an EFS workspace

Three organizations on Claude Models on Google Cloud (Anthropic managed) each turned on Enterprise Frontier Safeguards (EFS, in beta) for a new workspace. All three ran the same checks, with different outcomes.

**Harbor Logistics passed every check.** Its admin sent non-sensitive test requests with the new workspace's ID and saw a new object under `safeguards-data/slab/` in the organization's folder of the bucket, which no other workspace used. She waited 10 minutes from that object's arrival and confirmed in the Claude Console, on the Workspaces page, that **Cases, transcripts** under **Data retention** showed the bucket. Harbor then moved its traffic.

**Lindgren Press had to ask first.** It has a Legacy Zero Data Retention (ZDR) arrangement, and its admin still kept the tests free of sensitive data. Legacy ZDR gives no exception: before the bucket selection takes effect, Sealed Safety Data might go to Anthropic-managed storage. New objects did appear, but an earlier workspace already sent data to the same bucket, so those objects couldn't show that the new change had taken effect. Lindgren asked its Anthropic account team before sending real traffic.

**Okafor Studios stopped at the Console check.** The first object arrived in a bucket used by no other workspace, and the 10 minutes passed. However, **Cases, transcripts** was missing from the workspace's settings. Okafor held its real traffic and contacted its Anthropic account team, as it would have if the setting had shown something other than its bucket.

Lindgren's and Okafor's results are the two outcomes of this check that lead to the account team before real traffic begins.